Sometimes a quick question for Claude does not justify switching to the Claude app. On iOS 18 and above, a person can send that question or task from Siri, from Spotlight search, from the Share menu, or from any other app that supports iOS intents. The feature of Claude for iOS behind all of these entry points is the "Ask Claude" intent. It works on its own, with no shortcut to build first, and what is sent through it still counts toward the overall usage limit.